**`ANTHROPIC_DEFAULT_MODEL` and resumed sessions**

`ANTHROPIC_DEFAULT_MODEL`, supported from Claude Code v2.1.236, reaches beyond new sessions. When it sets your starting model, sessions resumed with `claude --resume` or `--continue` start on that model too. The variable sets the starting model only when `--model`, `ANTHROPIC_MODEL`, a `model` value in a settings file and an organization default model are all absent, and Claude Code isn't ignoring it for another reason.